**Q: Done with a test run in Claude Managed Agents. One-liner to get rid of the session in Ruby?**

Call `delete` on the sessions namespace of the Anthropic Ruby SDK and give it the session's ID:

```ruby
client.beta.sessions.delete(session.id)
```

The `session` variable is the object that `client.beta.sessions.create` returned. Two similarly named methods target other things, so check the namespace. `client.beta.sessions.resources.delete(resource.id, session_id: session.id)` detaches a single resource, such as a mounted file, from a session. `client.beta.environments.delete(environment.id)` removes an environment, and it works only if no sessions reference that environment. To delete the session itself, the method sits directly on `client.beta.sessions`.